**Five mistaken assumptions about Inference hooks**

Inference hooks hold content in a Claude Enterprise organization until an AI security server returns allow or deny. These beliefs about them are wrong.

**"Allowing the feature starts inspection."** Turning on **Allow for your organization**, found in claude.ai under **Organization settings** > **Data and privacy** > **Inference hooks**, unlocks the settings page and always sets **Enforce verdicts** to off. That holds even when enforcement was on before, and nothing is inspected until the switch is turned back on.

**"Shadow mode is a third way to handle outages."** **Mode**, under **Failure handling**, offers two failure policies for when the server is unreachable or verdicts time out. **Block the request** fails closed and stops inference. **Allow the request** fails open and lets the request reach the model uninspected. **Shadow mode** is a rollout tool.

**"A passing connection test covers files."** File checks are in beta, and they rely on file frames, which **Test connection** never sends. Its verdict proves that the server answered. Whether the server inspects file frames or accepts large request bodies remains untested.

**"Allow the request means a file is never refused during a failure."** That option normally lets a file proceed, but some failures can refuse a file under either setting, even when file checks are off.

**"Block the request means no file gets through unchecked."** It normally refuses the file during a failure. However, when Anthropic can't read whether the organization may use Inference hooks, the file proceeds unchecked under **Block the request**, and the organization's size limit doesn't apply.